**Reading and updating tax data from Claude**

Someone who keeps tax data in Anrok and wants Claude both to read it and to update it can use a plugin from the Claude marketplace. That plugin is named Anrok, and its page is claude.com/marketplace/plugins/anrok. The page lists 24 tools, meaning named operations that Claude can call, and they range from lookups such as `get_transaction` to changes such as `create_customer`.